**Shrinking a Claude Code conversation without altering files**

You may want a shorter conversation in Claude Code while your code stays exactly as it is and the earlier details remain reachable. One kind of rewind menu action meets both conditions. Files on disk are left alone, and since the session transcript retains the original messages, Claude is able to refer back to them. That action is summarizing, offered under `/rewind` as **Summarize from here** and **Summarize up to here**.